**Q: Claude picked a sign-in method on its own when I entered my MCP server's URL. Am I stuck with it?**

No. When you add a custom connector, Claude detects a Sign-in method for the remote MCP (Model Context Protocol) server. Check the detected option, and change it if your server needs something different. The three choices are "OAuth," "API key," and "No sign-in."

Choosing "OAuth" brings a second decision, which is how Claude identifies itself to the server:

- "Claude's OAuth client (CIMD)"
- "Automatic registration (DCR)"
- "Your own OAuth client"

Pick the last one only if the server's documentation says it requires a client that you register yourself.